**Worked Example: A Campaign Announcement with Brand Tone Skills - Automations.app**

Consider a hypothetical marketing team that has an approved brand voice guide and one approved announcement. The team has three separate tasks, and each matches a skill in the Brand Tone Skills - Automations.app plugin from the Claude marketplace.

**Task 1: Give the brand rules to AI agents.** The team drafts with both Claude and ChatGPT and wants each to receive the brand rules. This is the purpose of `brand-voice-agent-handoff`, which is meant for handing such rules to ChatGPT, Claude or other AI agents. Given the approved guide, the skill produces AI writing context, templates and review instructions that are concise and reusable.

**Task 2: Run the announcement as a coordinated campaign.** The same message has to go on the website, into email, onto social channels, inside the app and to the sales team. The `brand-voice-channel-adaptation` skill covers those five variants. It keeps them consistent with one another while fitting structure and tone to each channel. Besides coordinated campaigns, it is intended for editorial rollout.

**Task 3: Take the copy to a second market.** For this the team supplies its copy to `brand-voice-localization`, which adapts brand copy for another language or market. The adaptation is meant to preserve four things: brand voice, factual meaning, terminology and cultural suitability. If the team already had a translation, the same skill would apply, because translation review is one of its uses alongside localization.